**Q: I assumed EFS is decided per user profile, so an unmarked customer's calls through our EFS-enabled workspace would just be handled normally. True?**

That assumption is wrong. In a Claude Platform workspace with Enterprise Frontier Safeguards (EFS) on, EFS applies to every request that goes through it, and your platform's bucket holds the safety data for those requests. For that reason, never route a customer without EFS through that workspace. Their requests belong in the workspace without EFS, carrying the ID of their unmarked user profile. If the customer is already on EFS, follow the procedure for moving a customer's traffic off EFS.